A tester on a real-estate team's Android app reports that after leaving a video tour and entering again, the app reacts twice to the same event. The team also plans to ship an update next week.

Both concerns fall under "Confirm Cleanup + Upgrade Posture" in the Video SDK Android runbook, part of the partner-built Zoom plugin in Anthropic's `anthropics/knowledge-work-plugins` repository. For a Zoom Video SDK Android app, it advises three things.

The app should leave or end the session and release its helper and client resources. It should remove its listeners, the code registered to receive session events, in order to avoid duplicate callbacks on rejoin. And the team should re-check SDK version compatibility before deployment updates.

The double reaction matches the duplicate callbacks that listener removal is meant to avoid, so the developers can look there. The compatibility check goes on their list ahead of next week's update.